A meeting-transcript product summarizes calls with Claude, and it is a non-promptable offering. A bank has begun asking about applying to Anthropic, and the account manager wants to email links today and move the bank's traffic over early.

For customers who apply to Anthropic for Enterprise Frontier Safeguards (EFS), Claude Platform sets an order. With a non-promptable offering, the platform first checks which customers it can serve with EFS, and only afterward sends any links.

Moving traffic early is also out. The platform serves the bank as a customer without EFS until the last onboarding step, which comes after approval and after the bank's bucket and key are set up. That step is sending requests with the bank's user profile ID in the `anthropic-user-profile-id` header.